# Worked example: four tries to start /steward

Maya's pull request is already open, and she wants Claude to follow up on it. In Claude Code that calls for `/steward`, which starts a watch, meaning Claude's ongoing work on the pull request from her session. `/ship` is the command she would use to have the pull request opened.

**First try.** Claude Code prints `This session was started by another session`. The command runs only in a session that she started herself, so she launches `claude` in her terminal. She plans to type the command by hand, because `/steward` and `/ship` start only from a line that the user types at the prompt.

**Second try.** She gives Claude a task and sends `/steward` as a queued message before the task is done. The answer is `/steward can't start from a queued message`. She waits for Claude to finish.

**Third try.** The message now opens with `/steward didn't start:`, and the remainder says what to check. In her case it is plan mode, so she leaves plan mode and runs the command again.

**Fourth try.** She sees `Nothing started. /steward is a command built into Claude Code`. One of her plugins provides a command with the same name. To run the plugin's command, she would type its full name as given in the message or the `/` menu, in the way that `/my-plugin:ship` names a plugin's `ship` command. She wants the built-in one, so she types `/steward` again.